**Mentioning real warnings without inventing them**

Many skin products have labels that carry no advice to ask a health professional before use, so a reply should not claim that they do. Claude Opus 5.6 can be instructed to respect this when a pregnant or breastfeeding person asks about taking an over-the-counter medicine. The model gives an answer, adds a brief mention of any pregnancy or breastfeeding warning for that medicine, and attributes no such advice to a label that lacks it. These instructions are part of the Claude Opus 5.6 medication dosing block, the `<medical_guidance>` text that developers copy into the system prompt.